**When short answers fail a word-for-word check**

Nkechi tests a library's policy assistant with a script that compares replies to reference text. Brief, accurate replies keep failing because they use fewer words. The Claude Cookbook guide "Retrieval augmented generation" (July 2, 2024) avoids this with an LLM judge, a model that compares the pipeline's Generated Answer with a reference Correct Answer and grades on substance.

A more concise Generated Answer is marked correct if it contains the same essential information, contradicts nothing and is missing nothing critical. In the recorded run, judge Claude 3.5 Sonnet passed a short Claude 3 Haiku answer that named both ways to supply an API key: the `ANTHROPIC_API_KEY` environment variable and passing the key when initializing the client. It treated the omitted phrase "by default" as supplementary. The same judge failed another answer that missed one of two key methods, calling that a critical error.